**Exercising a commerce agent with no credentials**

Running the shopping agent or the merchant agent from Anthropic's commerce-agents repository normally calls for an Anthropic API key, cloud credentials or a gateway token. When none of those is available, the deployment guide offers another route, which is to script the model instead of calling a real one. The tool for this is `FakeClient`, found in the `commerce_common.testing` module.

```python
from commerce_common.testing import FakeClient
```